# How to Find the Right Effort Level for a Task You Repeat in Claude

Claude's effort setting, available in Claude Chat and Cowork, determines how thoroughly Claude works on a task by itself before replying. Claude comes set at a default effort, which is the recommended balance for everyday work. That default weighs thoroughness against speed and usage, and it works well for most tasks. No single balance fits all work, though, so the effort controls let you spend more on tasks you judge worth it and less on the rest.

A short experiment shows where your own work falls.

1. Pick a task that you do regularly.
2. Run it at default effort.
3. Write down three things: how long it took, how complete the answer was, and how much you had to revise.
4. Run the same task again with effort one level lower, and record the same three observations.
5. Repeat the comparison until you have covered three different task types, then compare the results across them.

## Recognizing a good match

Two signs tell you that a level fits. The task is completed successfully in one turn or a few turns, without many follow-ups. Claude's response time also feels proportional to the task you gave it.

## If you also work in Claude Code

The same setting exists in Claude Code, where it goes with the `/effort` command:

```
/effort
```